The scope of Claude Platform's "Model deprecations" page is the whole Claude model family. Because no Claude model is left out, Claude Fable 5.1, released September 1, 2026 and now a legacy model, is among those it covers, as is its successor Claude Fable 5.2. For each model, the page reports lifecycle status and retirement commitments. It is located at https://platform.claude.com/docs/en/about-claude/model-deprecations.